**If I put `claude-fable-5` in our Claude Code model allowlist, that pins everyone to Fable 5 exactly, right?**

It doesn't. In the `availableModels` allowlist, `claude-fable-5` works as a version prefix, and a prefix also matches later model IDs that add another segment to it. That one entry therefore permits Fable 5, Fable 5.1, and Fable 5.2. By contrast, `claude-fable-5-1` permits Fable 5.1 only.

An entry can take three forms:

* A model family, such as `sonnet`
* A version prefix, such as `claude-sonnet-4-5`
* A full model ID, such as `claude-sonnet-4-5-20250929`

Claude Code also has separate controls for blocking specific models or versions, which can make each model ID entry permit only the version it names.